**Q: On the Claude Security federation rule, I plan to leave the token lifetime and scope alone. Is that right, and does anything in the advanced options need changing?**

Leaving them is correct: the token lifetime stays at 10 minutes and the scope stays as it is. One advanced option does need attention in the workload identity federation rule for the Claude Security GitHub Action. Under **Advanced match options**, set **Subject pattern** to `<subject>:*`, where `<subject>` is your repository's OIDC subject. The Claude Console fills in the form without IDs, so replace it if your repository's form differs, as `repo:<owner>@<owner-id>/<repo>@<repo-id>` does. Under **Enable in workspaces**, select only the workspace you chose for this job.